**Q: I install everything through Homebrew, and my Claude Code always seems slightly behind what my teammates run. Can brew give me the newest build?**

Yes, through a second cask. Homebrew offers two for Claude Code, `claude-code` and `claude-code@latest`. The `claude-code` cask tracks the stable release channel and is typically about one week behind the latest release, which would account for a small gap. For the newest version, install the other one:

```bash
brew install --cask claude-code@latest
```

If the version you get is older than you expect, a stale local cask index is usually responsible, and `brew update` refreshes it. Also remember that a Homebrew install of Claude Code doesn't update itself by default the way a native install does.